Paralysis is what follows when a scientist's aim is as open-ended as "I want to do impactful work in cell engineering," according to Anthropic's Bio-Research plugin. The remedy is to add limits gradually, fixing a single parameter at a time, because constraints engender creativity. A researcher passes the associated self-check by having at least one concrete constraint in hand. The plugin's scientific-problem-selection skill describes this failure of under-constraining a project as the trap of "Too Few Fixed Parameters."